**Showing what Claude Code usage is buying**

At some point a Claude Code user may be asked what all of their usage actually buys. One way to answer is a personal impact report assembled from the user's own session transcripts. Anthropic's `claude-plugins-official` marketplace offers a plugin made for that conversation. It is called Receipts, and "receipts" is also its word for the report that it produces.